**How do I stop Claude from digging through my past chats?**

Open Settings > Your Claude and switch off the toggle next to **Search and reference chats**. If your account shows the older Settings layout, the path is Settings > Memory instead. This turns off chat search, the feature on paid plans (Pro, Max, Ultra, Team, and Enterprise) that lets Claude find and reference your previous conversations in a new chat.

Keep in mind that the toggle has a second effect. It also controls whether Claude Duet, a research preview for Pro, Max, and Ultra plans, can search your past chats, so switching it off stops Claude Duet from searching them too.